**Q: Everything I get from AI is a bland first draft. I figured that's just the ceiling for these tools. Am I wrong?**

The missing piece may be context that only you hold. Claude Academy's AI Capabilities and Limitations course makes the point that context is leverage: with the right context supplied, the same task can go from a mediocre first draft to something genuinely useful. An AI model attends only to what is in its context window, its fixed-size workspace, so it can't use material you haven't put there. Supply it upfront: a style guide, a past example of good work, or constraints specific to your role or audience. Try your usual request once bare and once, in a fresh conversation, with that material first, then compare.